**Q: If I push Auto mode rules to Claude Desktop on 3P, what happens to rules that users already have? And which wins when an allow and a deny conflict?**

The rules in the `autoModeRules` key of Claude Desktop on 3P (third-party mode) join the other rule lists. They are combined with the app's own rules, the user's rules and the rules in the device's Claude Code managed settings.

For conflicts, the kind of deny matters. A `soft_deny` line blocks an action unless the user asked for it, and an `allow` line can overrule it. A `hard_deny` line blocks an action even when the user asked for it, and an `allow` line never overrules it. Start each list with `$defaults`, because a list without it can replace the built-in rules.